Running Temporal Workers on AWS Lambda, with the Worker Controller Instance (WCI) driving them, is one of the jobs that the Temporal plugin in the Claude marketplace covers. Phrases like "Temporal serverless" and "serverless worker" in a user's request are listed as cues for the relevant skill. That skill, which handles both deployment and operation on serverless compute, is `temporal-serverless`.